A travel company's trip-building agent assembles multi-country itineraries and pauses at tricky visa-timing puzzles to get a second opinion from another model. The developer is moving the main agent to Claude Fable 5.2 and hopes to keep a cheaper Opus model in the second-opinion role.

On Claude Platform this pattern is the advisor tool: the executor is the model doing the task, and the advisor is the model it consults. When the executor is Claude Fable 5.2, only two advisors are accepted:

- `claude-fable-5-2`
- `claude-mythos-5-2`

An Opus model is not accepted, and neither is Claude Fable 5.1. Claude Mythos 5.2 is available only to organizations verified through Anthropic's verification programs, so a travel company without that access has one choice. It sets the advisor to `claude-fable-5-2`, the same model as the executor.